**What a listed service account record contains**

Creation, update and archiving each get a pair of fields in Anthropic's sample service account record: `created_at` with `created_by_actor_id`, `updated_at` with `updated_by_actor_id`, and `archived_at` with `archived_by_actor_id`. The remaining five are `id`, `name`, `description`, `organization_role` and `type`. This record is the ServiceAccount shown in the example response of List Service Accounts, the Claude API endpoint at `GET /v1/organizations/service_accounts` that takes an `org:admin`-scoped OAuth access token and not an Admin API key.